A planetarium's show-writing agent runs in a container with all outbound traffic blocked, yet its drafts cite pages that it clearly just read online. The firewall is working. In Claude Managed Agents, `web_search` and `web_fetch` execute on Anthropic's servers in both `cloud` and `self_hosted` environments, so their requests never pass through the planetarium's network.

Two levels of control apply to these tools. The first is the agent toolset: `enabled` turns each tool on or off, and `allowed_domains` / `blocked_domains` restrict it per tool. The second is the organization's web settings, found on the Console's Capabilities page.

For an agent that should consult only a few astronomy sites, the developer lists them in `allowed_domains`; for no web access at all, both tools are turned off. The firewall still matters for bash and code running in the sandbox, since sandbox egress has no default restriction.